**Resolution-independent boxes from Claude's output**

A dataset may store boxes in a form that doesn't depend on image size, with every edge expressed from 0 to 1000. Asking Claude to answer in that form is a poor way to fill it, because such normalized values are something Claude handles badly. The division is easy for a program: a point 364 px across an image processed at 1456 px wide is 250 on that scale. The Claude API prompt should therefore request absolute pixel coordinates and leave the arithmetic to the application.